Warm neutrals such as `F5F5DC`, `FAF0E6`, `FAEBD7` and `FFF8E1` are the wrong fallback when a user hasn't said what background a slide deck should have; the right choices are the user's brand palette or plain white, `FFFFFF`. A related rule discourages reaching for blue out of habit and asks for colors tied to the particular subject. Both points are listed among the common mistakes in the `pptx` skill, Claude's PowerPoint instructions in Anthropic's anthropics/skills repository.